Which plugins does our organization have, who may use each one, and how do new versions ship from our own pipeline? A Claude Enterprise organization could handle all three questions with a single interface, the Plugins API. It came out of beta on December 14, 2026, when `ce-plugins-2026-09-01` stopped being a required header. Requests that omitted it needed a valid `anthropic-version` header.